Back from a long leave, Amara has nine Claude Code plugins to bring up to date, seven of them from her company's marketplace. She goes looking for an "update everything" command and can't find one.

Claude Code has no command that updates every plugin at once. The closest option works one marketplace at a time. In a session, Amara runs `/plugin`, goes to the **Marketplaces** tab, selects the company marketplace, and chooses **Update marketplace**. That action refreshes the marketplace's listing, updates the plugins she installed from it, and reports any plugin it left for her to update herself.

Plugins with a `command` source, or whose marketplace entry sets a `headersHelper` command, aren't updated this way. She updates those from the **Installed** tab or with `claude plugin update <plugin>@<marketplace>`, then repeats the steps for her other marketplaces.